**How many tools does the Rome2Rio plugin give Claude, and what are they called?**

There are two. Under its "Tools" heading, the Rome2Rio page in the Claude marketplace lists `get-routes` and `get-schedules`. Both names are lowercase, begin with `get` and use a hyphen. The listing gives the tool names alone, without describing their parameters or outputs. For context, it describes the plugin as a whole as offering door-to-door route options with travel times, connections and estimated prices, and as showing schedules and ticket details when those are available.